Lawyers who want to speed up legal research, drafting and review with AI agents can find a product aimed at that work on the Claude Marketplace. The offering is Harvey, presented there as a legal AI platform powered by Claude. According to the listing, its agents are built for lawyers, and the promised benefit is getting research, drafting and review of legal work done faster.